**Glossary: terms behind Claude Opus 5.6 conversation history rules**

**Append-only conversation.** A Messages API conversation that grows only at its end. Claude Opus 5.6 needs conversations in this form, and Claude Sonnet 5.6 follows the same rule. Handing a conversation from one model to another is no exception: the turns that already exist stay as they are.

**Prefix check.** The test that the Claude API runs when a request to Claude Opus 5.6 sends a `thinking` block back. The API verifies that what precedes the block is unchanged: the `system` prompt (ruby: `system_`; csharp, go: `System`), the `tools` (csharp, go: `Tools`), and the earlier messages.

**"Bound to a different conversation."** The wording of the 400 error that a failed prefix check produces by default. Message Batches items differ. By default a failing item receives no error, and the API can drop the blocks that failed.

**Progress update.** A `thinking` block whose content is text written between tool calls. On Claude Opus 5.6 it goes back to the API at the position where it arrived, like any other thinking block.

**Empty thinking block.** A `thinking` block with no visible text. It still belongs in the history, in its original place, so code that filters out blank content has to leave it alone.

**Pinned MCP tool list (beta).** A pinned list of tools for the MCP connector. Without one, a change to an MCP server's tools can make a Claude Opus 5.6 request fail the prefix check.

**Managed history.** Conversation history kept by a product, such as the Claude Agent SDK, instead of by your own code. Whether the prefix check affects such a setup is something to find out for that product before switching to Claude Opus 5.6.